The bar-prep-questions skill, part of the law-student plugin in Anthropic's claude-for-legal GitHub repository, acknowledges that it does not know every state's idiosyncrasies with confidence. When the student's jurisdiction has a known divergence but Claude is unsure of the specific current rule, the skill tells Claude not to invent one and to flag the point instead:

```
[UNCERTAIN: CA's exact rule here — verify against CA-specific prep materials (e.g., your prep course's California supplement, the California Bar's released essay graded answers)]
```

Its reasoning is that a wrong California rule stated confidently costs more than flagging uncertainty.